A consultant hosts one server running Anthropic's sample agent for Linear. Her own Linear workspace installed the agent first. Now a partner company tries to install it from their workspace and is refused.

That refusal is how the anthropics/claude-quickstarts version of the Linear × Claude Managed Agents example behaves. The bridge, the app linking Linear to Anthropic's hosted agent runtime, is owned by the first Linear workspace that installs the agent. Installs from any other workspace are refused unless that workspace is listed in `LINEAR_ALLOWED_ORG_IDS`.

The old version in anthropics/claude-cookbooks let any workspace that could reach the server install the agent, so someone used to that version may not expect the block. To admit the partner, she lists their workspace in `LINEAR_ALLOWED_ORG_IDS`. Install order matters as well, since whichever workspace installs first becomes the owner.